**Our Bundle lists `acme/web` as read-only, yet Claude wrote to it**

*I'm fairly new to Claude Tag. I set up one Bundle for a Slack channel and put the repo only in `read_only_repositories`. Where did write access come from?*

Look at the session's other Bundles. A Claude Tag session can write to a repository if any one of its Bundles grants write access, even when a different Bundle grants only read-only access. Your read-only entry doesn't override a write grant held elsewhere.

The other grant may not be in a Bundle that you created. Bundles that Claude Tag manages count as well, and a channel's own Bundle is one example. This rule applies when you manage access through the Claude Tag API, which is in beta and available to Claude Enterprise organizations only.